**Q: Swapped my model to Claude Opus 5.6 and now get a 400. I send `thinking: {"type": "disabled"}` like before. Would lowering effort fix it?**

It won't. Claude Opus 5.6 returns a 400 error for `thinking: {"type": "disabled"}` at every effort level, and its adaptive thinking is always on. If you used to run with thinking off, omit the `thinking` field (`Thinking` in the C# and Go SDKs). While migrating, retest your effort level as well. A given level yields a different amount of thinking than it did on Claude Opus 5.5, and the `medium` default sits one level below the default of Claude Opus 5 and earlier Opus models.